Export in Claude 3D Builds (beta, on Pro, Max, and Ultra plans) is reached by clicking "Share," then "Export," and it offers three formats. STL suits most 3D programs and carries the shape only. 3MF is for 3D printing with colors and print settings. STEP is for opening the design in other computer-aided design (CAD) programs.